A dashboard at a camping-gear rental shop shows one pod where there used to be two. The developer shrank the new Kubernetes deployment during a certificate migration for Claude's link to the reservations server and is asking whether it must stay that small.

It can grow again, though nothing requires that. Changing an MCP tunnel's certificate option in Claude Enterprise ends with an optional step for Helm. The second install was kept at `1` so that it fit beside a default install's two clients within the total of three tunnel clients (pods and hosts).

The step comes last, after the first install has been removed and any removed hosts have been added back. The developer raises the second install's `gateway.replicaCount` to the first install's value, here `2`, and applies the change, keeping all installs at three clients or fewer.